The Code Modernization plugin for Claude Code recomputes every verdict in its proof from current evidence each time, and none is carried over from an earlier run. A verdict is the plugin's per-module result on whether the new code behaves like the old. Items that a person must decide, namely open questions, exit criteria and the sign-off, are listed as waiting for a person and are never ticked automatically.